**Q: What is "Intuit QuickBooks in Claude"? Is it a separate app?**

Intuit QuickBooks in Claude is a plugin for the Claude product, something you add to Claude from its Plugins area. Its job is bookkeeping work in QuickBooks, and it covers three kinds of task: categorizing transactions, reconciling accounts, and managing bills. Anthropic announced it in the Claude changelog with an entry titled "Intuit QuickBooks in Claude is now available," which lists the product as Claude and the feature as Plugins. In the US, the plugin is offered on all plans, on web and desktop.